**Q: Our single-page app is only for paying customers who log in. Since it isn't public, shipping the Claude API key in the front-end JavaScript seems fine. Am I wrong?**

Yes. A login changes who can open the page, but everyone who does use it can read a credential in its code, so each of those customers could read your key. Credentials for the Claude API don't belong in code that runs in users' browsers.

The typical design for a web app has three parts. Your front end sends its request to a back end that you run, the back end holds the credential, and the back end makes the call to the Claude API.